The default policy for custom tools in Claude Managed Agents (beta) is `always_allow`, and it hands each call to your application with no check at all. Since your application is what runs these tools, two changes are recommended. First, set the policy to `auto` so the server evaluates calls, or to `always_ask` if the tool's effects cannot be undone or relayed end-user text alone should not trigger it. Second, have your code execute only the calls that are allowed.